To see side by side how rival companies present themselves, a marketer needs their taglines, target buyers, key differentiators, tone or voice and core value propositions laid out in one grid. Anthropic's marketing plugin, from the knowledge-work-plugins repository on GitHub, builds that grid when a user runs `/competitive-brief`. A column for the user's business appears only when the user has supplied positioning context; without it, the skill's instructions leave that column out. The competitive-brief skill calls this five-dimension table the Messaging Comparison Matrix.